Reviewing a junior colleague's pull request, a backend engineer sees calls to Zoom written in several different styles and wants to know what a call through Zoom's own JavaScript package should look like. In `@zoom/rivet`, Zoom's Rivet package, such calls go through endpoint wrappers. The Rivet Reference Map in the partner-built Zoom plugin (anthropics/knowledge-work-plugins) gives the pattern:

```
client.endpoints.<group>.<operation>({ path, query, body })
```

`<group>` and `<operation>` are placeholders, to be replaced with the real group and operation names. The argument is a single object, with the keys `path`, `query` and `body`. The map also notes that each Rivet module generally exposes an `*Endpoints` wrapper class. The reviewer can compare each call in the pull request against this shape and look up actual names in the TypeDoc reference at https://zoom.github.io/rivet-javascript/modules.html.